A finding raised by the automated systems that look for misuse in Claude traffic can reach a small, specialized team inside Anthropic. That happens when the workspace's encrypted prompts and responses are held on Anthropic-managed storage and the workspace has a particular review setting on. The setting is called Anthropic Human Review. It does not apply to the beta Enterprise Frontier Safeguards (EFS) offering, which uses customer-owned storage and keeps this review off at all times.